**Why planted instructions cannot change a repository through the daily-brief agent**

Text written by other people is the input of Anthropic's daily-brief agent, and the security notes of this Claude Managed Agents quickstart assume that any such text may attempt to steer it. No approval step stands in front of the agent's GitHub tools, so a human check is not what protects the repositories. The protection comes from the credential: a planted instruction has no way to write, since the GitHub token given to the agent is read-only.